When Claude determines that it needs a tool, it generates a tool use request, and in the Claude API workflow as documented in July 2024 the execution happens on the client side. The application reads which tool Claude named and what input it supplied, executes that tool itself, and returns the outcome in a `tool_result` content block. The signal that starts this sequence is the response's `stop_reason` field holding the value `"tool_use"`.